`api.anthropic.com` and `https://api.anthropic.com` are different audience values, and the mismatch can make the OIDC JWT exchange fail while a Claude Platform MCP tunnel (research preview) is being set up. The Helm chart uses the first, schemeless form by default. If your federation rule expects the second, change the chart value `api.wif.audience` to it. When the audiences already agree, go through the other causes shared with every Workload Identity Federation exchange, namely subject, issuer, JWKS and lifetime.